Every night, an automated test suite for a furniture retailer's shopping agent starts a batch of trial conversations. The QA engineer assumed these would vanish once each run finished, yet transcripts from weeks ago are still there.

That is how Claude Managed Agents (beta, header `managed-agents-2026-04-01`) works. A session is a stateful resource, and its transcript persists until the developer deletes it. The suite creates one per test with the Python SDK, passing a vault that holds the test user's credentials:

```python
session = client.beta.sessions.create(
    agent=agent.id,
    environment_id=environment.id,
    vault_ids=[vault.id],
    title="Nightly checkout test",
)
```

If the team wants the old transcripts gone, the suite needs its own teardown step that deletes them. If it wants to study an old failure, it can leave them in place, since they remain until that deletion happens.